**How do I give my agent API keys for third-party tools?**

*My Claude Agent SDK agent calls a few outside services. I've always just dropped keys into environment variables. Same deal here?*

For outbound tools, keep the credentials out of the agent's environment. Route the agent's outbound calls through a proxy, and have the proxy inject the API key after the request has left the container. The work is split in two: the agent makes the call, and the proxy adds the credential.

Suppose the agent queries a weather service. It sends its request with no key attached, the request exits the container, and the proxy adds the weather service's key before forwarding it. The container still needs outbound access for those tool calls.